**Q: I build apps on Lovable and heard they had good things to say about Claude Opus 5.5. What did they actually notice?**

In a testimonial on Anthropic's Claude Platform page, Lovable said Claude Opus 5.5 means "faster builds with the same quality" for Lovable builders, whether they are starting from scratch or working on a live app. The testimonial names three behaviors: Claude Opus 5.5 gathers context once, makes fewer and more complete edits, and doesn't get stuck retrying. It also reports that the model finishes "in a third to half fewer steps" while using significantly fewer tokens along the way. These observations are Lovable's own claims about the model.